# Migration note: replacing hand-written HTTP calls with the Anthropic PHP SDK

An application that builds its own HTTP requests to the Claude API can hand that work to the Anthropic PHP SDK, provided it runs PHP 8.1.0 or higher.

**Dependencies.** The Composer package is `anthropic-ai/sdk`. Install it together with Guzzle 7:

```bash
composer require "anthropic-ai/sdk" "guzzlehttp/guzzle:^7"
```

**Transport.** The SDK talks HTTP through PSR-18, the PHP standard interface for HTTP clients, and detects an installed PSR-18 client by itself. Guzzle is the recommended one: streaming depends on a client that returns the response body incrementally, and the SDK configures Guzzle that way whenever Guzzle is the client it discovers.

**Request body.** The payload becomes PHP named parameters. Any parameter with a default value has to be set by name, never by position.

```php
use Anthropic\Messages\Model;

$client = new Client();

$message = $client->messages->create(
    maxTokens: 1024,
    messages: [['role' => 'user', 'content' => 'Suggest a name for a bakery.']],
    model: Model::CLAUDE_OPUS_5_6,
);
```

**Response parsing.** Locate a `TextBlock` object inside `$message->content`. The null-safe operator `?->` keeps the line from failing when no such block is found.

```php
$textBlock = array_find($message->content, static fn ($block): bool => $block instanceof \Anthropic\Messages\TextBlock);
echo $textBlock?->text;
```

**Authentication.** Check which kind of API key the old code used. A personal or service account key that is scoped to the organization requires the workspace ID in the `anthropic-workspace-id` request header, and the SDK has a per-request option for selecting the workspace. Workload Identity Federation is another authentication option.